**What's the cheapest way to use Claude's 1-hour prompt cache when 2,000 batched support tickets all start with the same triage instructions?**

Split the work into two Message Batches API submissions. The most cost-effective sequence is this:

1. Gather the message requests that share a prefix, here the tickets that begin with the triage instructions.
2. Send a batch containing a single request that has this prefix and a 1-hour cache block. That request writes the prefix to the 1-hour cache.
3. As soon as that batch is complete, submit the remaining 1,999 requests.

Step 3 depends on you monitoring the first job, because that is how you learn it has finished. Cache hits in batches are still best-effort, since requests can be processed concurrently and in any order.